**Pointing Claude Code at a collector**

A freelance developer named Kwame has a telemetry collector listening on port 4317 of his laptop. He enabled telemetry in Claude Code and chose `otlp` as the exporter, but he has not yet told Claude Code where the data should go or which token to present.

The OTLP exporter in Claude Code's OpenTelemetry support is configured with environment variables. `OTEL_EXPORTER_OTLP_PROTOCOL` names the protocol, `OTEL_EXPORTER_OTLP_ENDPOINT` gives the collector's address, and `OTEL_EXPORTER_OTLP_HEADERS` carries authentication. The headers variable is needed only if authentication is required. Kwame sets them before he runs `claude`:

```bash
export CLAUDE_CODE_ENABLE_TELEMETRY=1
export OTEL_METRICS_EXPORTER=otlp
export OTEL_EXPORTER_OTLP_PROTOCOL=grpc
export OTEL_EXPORTER_OTLP_ENDPOINT=http://localhost:4317
export OTEL_EXPORTER_OTLP_HEADERS="Authorization=Bearer your-token"
claude
```

He swaps `your-token` for his real token, or drops that line if his collector accepts data without authentication.